An ad-bidding company's review pipeline has two parts. Claude Opus 4.8 reads each diff and lists bugs, then a second job merges duplicates and ranks what remains. The first prompt never mentions the second job and asks for confident findings only, so results are thinned twice.

When a harness has a separate verification, deduplication, or ranking stage, tell Claude Opus 4.8 explicitly that its job at the finding stage is coverage rather than filtering. Moving confidence filtering out of the finding step often helps. The recommended prompt asks for every issue and says:

```text
Do not filter for importance or confidence at this stage - a separate verification step will do that.
```

A sister team with no second job asks whether the wording is off limits to them. It isn't: the prompt can be used without an actual second step.